**I look after our proxy. Do updates for the Claude Science desktop app on a Mac always go through the proxy configured in the app?**

Only when the app opens in a browser tab. In that form it checks in the background, displays **Update available**, and uses the app's proxy settings for update connections. When it opens in its own window, it downloads updates without being asked and installs them when the app quits. Those connections follow the proxy in macOS network settings and rely on the certificates that macOS trusts. All of this describes the standalone app, which has closed: access ended on December 16, 2026 (January 8, 2027 for Enterprise), and Claude Science is now in Claude.